The progress test is rule (iv) for the judge's summary in the math-proof plugin's siege skill, applied from round ESC_ROUND on. The judge says whether the last two rounds produced progress on the chain, the derivation of the goal from proved results plus one missing statement. Only four things count: a proof of the missing statement; a proof of the [GOAL] claim; a new PROVED result that holds for every object the hypotheses admit and shortens the chain; or replacement of the missing statement by a strictly simpler one (simpler, not merely narrower).